**ZDR status of Managed Agents memory stores? Any exceptions?**

Not eligible, with one exception. Memory stores, the beta Claude Managed Agents feature that gives agents persistent memory across sessions, fall outside zero data retention (ZDR) unless you run self-hosted Managed Agents under Legacy ZDR. Sessions in Managed Agents are stateful resources, and a session's transcript stays stored until you delete it. That is separate from the agent's context: each session starts fresh by default, yet the earlier session's transcript persists. Before counting on self-hosting, note that sessions on self-hosted environments can't use memory stores on Claude Platform on AWS or on Claude Models on Google Cloud (Anthropic managed).